**Handling 429 and 503 responses from the Analytics API**

Sending a fifth simultaneous request, or going past roughly 60 requests in a minute, gets a Claude for Government organization a 429 from the Analytics API (in beta). The per-minute allowance is shared by all of the organization's keys, so an extra key doesn't add capacity. For a 429 or a 503, the possible codes are `rate_limited`, `too_many_in_flight`, and `reports_unavailable`, and all have the same remedy: pause, then retry. The length of the pause, in seconds, is in the response's `Retry-After` header.